**Zoom webhook subscriptions over the API: same path for create, read and update?**

Yes. According to the webhook subscriptions reference in the partner-built Zoom plugin (Anthropic's knowledge-work-plugins repository), Zoom's Webhook Subscriptions API uses `/webhooks/options` for all three, and the HTTP method decides the operation.

`POST /webhooks/options` creates a subscription from a body holding `notification_endpoint_url` and `events`:

```json
{
  "notification_endpoint_url": "https://your-server.com/zoom/webhook",
  "events": [
    "meeting.started",
    "meeting.ended",
    "meeting.participant_joined",
    "recording.completed"
  ]
}
```

`GET /webhooks/options` returns the endpoint URL and the events list in that same shape. `PATCH /webhooks/options` updates the subscription, and its body contains an `events` array of event types.